Carlos has a long migration conversation in the Claude Code CLI. He would like to review the changes in the Claude Desktop app for an afternoon, but he hesitates. He fears ending up with two diverging versions, or losing the conversation from his terminal for good, so he has been saving transcripts by hand.

The `/resume` command in Desktop's Code tab avoids both outcomes. After he closes the session in the terminal, types `/resume` in the prompt box of a local Desktop session, and selects the conversation, Desktop continues the same session with its full conversation and context. It does not make a copy. When Carlos returns to the terminal, he can still find that session with:

```bash
claude --resume
```

Desktop's `/resume` isn't available in SSH, WSL, or cloud sessions.